**Q: mTLS and "can I trust this server" questions for MCP: Auth IG, or somewhere else?**

Somewhere else, in both cases. The Authorization Interest Group of the Model Context Protocol (MCP) lists both subjects as out of scope. Transport security, meaning TLS, mTLS, and certificate handling, belongs to the Transports WG (Working Group). Server identity, provenance, and trust signalling belong to the Server Card / Registry efforts. These remain related groups: identity, discovery metadata, and trust establishment intersect with how authorization servers and resource servers are located and verified, and transport changes affect where credentials are carried.